**Calling Get chat messages with curl**

Get chat messages is the Compliance API endpoint at `GET /v1/compliance/apps/chats/{claude_chat_id}/messages` in the Claude API. It returns the message history and file metadata of one chat. A curl call puts the chat's tagged ID (such as `claude_chat_abc123`) in the path, sets the `anthropic-version` header to `2026-10-21`, and sends the compliance API key as a Bearer token in the `Authorization` header:

```bash
curl https://api.anthropic.com/v1/compliance/apps/chats/$CLAUDE_CHAT_ID/messages \
    -H 'anthropic-version: 2026-10-21' \
    -H "Authorization: Bearer $ANTHROPIC_COMPLIANCE_API_KEY"
```

The shell variables `CLAUDE_CHAT_ID` and `ANTHROPIC_COMPLIANCE_API_KEY` hold the chat ID and the key.